Which credential should the code that makes Claude requests for your end customers use once it starts tagging them? The one it already has will do, provided two things hold. It belongs to the organization that serves those customers and holds their user profiles, and it can call the Messages API. A credential meeting both can send a user profile ID, the `uprof_` identifier for an end customer, on its requests.